Saving completion badges is the step to take before closing a Claude account that has been used on Claude Academy. Opening a badge on Your learning and choosing Download PDF produces a copy to keep. The order matters because Academy data, badges included, doesn't outlive the account: it is erased along with everything else when the Claude account is deleted.